**I only exported the agent's ID from my Terraform config. Is that enough to launch a Managed Agents session from a script?**

You're one value short. A Managed Agents session needs two things: the agent's `id` and the `environment_id`. Add an output for the environment's ID next to the one you already have for the agent, and let your script read both.

The outputs matter because the Anthropic Terraform provider doesn't treat sessions as resources. Your script starts the session through the SDK's method for creating a session, and Terraform outputs are how the two IDs reach it. Everything else that a session can name, such as the agent's `version` or the `vault_ids`, is optional.